To put the same watermark on all pages of a PDF, the watermark is kept in its own PDF and its first page, `pages[0]`, is merged into each document page. The merged pages are collected in a writer and saved as watermarked.pdf. The method doing the merging is pypdf's `merge_page`, as used in Anthropic's pdf skill on GitHub (anthropics/skills).

```python
from pypdf import PdfReader, PdfWriter

watermark = PdfReader("watermark.pdf").pages[0]
writer = PdfWriter()
for page in PdfReader("document.pdf").pages:
    page.merge_page(watermark)
    writer.add_page(page)
with open("watermarked.pdf", "wb") as output:
    writer.write(output)
```